Two paths are cached when the Claude Customer Support Agent quickstart is deployed as its README describes: `.next/cache/**/*` and `.npm/**/*`. The build artifacts come from the `.next` directory, matched by the pattern `"**/*"`. Both choices are made in the project's AWS Amplify YAML file, through `cache.paths` for the former and `artifacts.baseDirectory` with `artifacts.files` for the latter:

```yaml
artifacts:
  baseDirectory: .next
  files:
    - "**/*"
cache:
  paths:
    - .next/cache/**/*
    - .npm/**/*
```